A memory file may contain the target text on more than one line, or not at all. In both situations a handler for the Claude API memory tool should skip the edit and explain why. Repeated text gets "No replacement was performed. Multiple occurrences of old_str", then the text, its line numbers and "Please ensure it is unique". Absent text gets "No replacement was performed, old_str", then the text and "did not appear verbatim in {path}." One exact match is the requirement on the `old_str` field of the `str_replace` command.